**No "Keep your personal account separate" checkbox in the Claude Team upgrade**

A coworker told me to look for a "Keep your personal account separate" option when upgrading to Team, but my screen doesn't have one. What happens if I continue?

Without that checkbox, the upgrade creates a separate Claude Team plan under a new organization ID instead of converting your existing organization in place. That path applies to three cases: subscriptions bought through the Apple App Store, paused plans, and plans that use unsupported currencies. Your coworker's account likely qualified for the in-place route. If yours is an App Store subscription and you want to upgrade in place, cancel the iOS subscription first and wait until the billing period ends.